Monday morning, and a graduate student has deadlines spread over several boards with no sense of which fall in the next few days. Knowing the list is only half of it; he also needs hours set aside to do the work.

One use named in the Claude marketplace listing for the Trello connector is to get a clear view of what's on your plate and schedule time to get things done. The connector lets Claude interact with Trello boards, cards and tasks through plain-language requests once it has been configured. The listing's example prompt joins both steps in one sentence: "Show me any Trello cards due this week and book focus time on my calendar to get them done." The first half asks for the cards due this week, and the second asks for calendar time to complete them.